Deploy first, revoke second: that is the sequence for swapping a credential on a Claude Enterprise MCP tunnel. An Owner should leave the outgoing connect token or certificate authority (CA) in place until its replacement has been deployed. The overlap is possible because a single tunnel accepts more than one connect token and more than one CA.